**Questions in the staff check-in for a nonprofit's Claude policy**

The staff check-in is the anonymous form a nonprofit sends before writing its AI use policy for Claude (Team or Enterprise). It asks:

1. What are you already using AI for at work, if anything?
2. What would you want to use it for if you knew it was OK?
3. What type of data do you want to use with AI?

An optional field follows: "Anything else you'd like to share?"